The `chat` block is the smallest part of `mediaParams`, the example complete Zoom RTMS media configuration in the partner-built Zoom plugin from Anthropic's knowledge-work-plugins repository. It contains a single field, `content_type: 5`, which means TEXT. The `transcript` block in the same object uses that content type too, although it adds the language settings `src_language` and `enable_lid`.

```javascript
chat: {
  content_type: 5   // TEXT
}
```